**A snapshot from a single connected tool**

A small business owner with only one tool connected still gets a snapshot from Anthropic's small-business plugin, though a partial one. Connecting the full stack of tools yields the full picture. The snapshot scopes itself to whatever happens to be connected and does not require the complete set, a behavior described as degrading gracefully. The skill that works this way is business-pulse.